**Q: I heard Claude emits an "end-of-sequence token" when it's done. I'm on Vertex AI, and I've been scanning the reply text for it without luck. What does it look like?**

You won't see it in the reply, because the end-of-sequence token is a special signal and not visible text. Claude uses it to indicate that it has reached a natural conclusion, for example after finishing "Quantum mechanics is a form of computing."

Generating this token is one of three ways generation stops; the others are reaching your max tokens limit and encountering a predefined stop sequence. Instead of searching the text, read the stop reason in the response from Google Cloud's Vertex AI, which says why the model stopped generating.